**Shipping the tool together with the know-how**

Lena maintains a connector for her company's event-planning service. A connector is how an MCP server, a program that gives Claude tools, appears to people using Claude. Her customers keep a paragraph of instructions in a note and paste it into chats to explain when Claude should reach for her tools. She wants to hand out that guidance along with the connector.

A plugin fits. It can bundle her connector with a skill that teaches Claude when to use the connector, so the tools and the guidance travel as one package. Because her server already exists, she is packaging a skill and an existing connector, with no new server to write. She can then submit both to the directory, where submission for review is what lets people find a server in Claude.